**Conditional validity for mid-summary thinking blocks**

Thinking that appears in a reply generated while a summary is in progress is not valid unconditionally. If the application returns thinking blocks to a Claude model with preserved thinking, that thinking holds up only while the conditions for kept thinking are met. The reason is how background compaction (beta, Messages API, select models) classifies such messages: anything that joins the conversation between sending the compaction request and receiving its summary is a kept turn.